**Q: Who actually writes the text inside a Claude thinking block? It reads tidier than I expected.**

A different model writes it. Claude does its full thinking before it answers, and another model turns that thinking into a summary that keeps the key ideas. The summary is what the Claude API gives you in the thinking block, so it isn't Claude's word-for-word reasoning.

Changing `display`, the setting for how much of the reasoning you see, won't expose the original: no `display` value returns the raw thinking. For the rare case in which you need it, contact Anthropic sales at sales@anthropic.com.